To have a Claude Managed Agents session write a competitor-pricing report and be graded on it, first put your criteria in a Python string. Wrap that string as the `content` of a `text` rubric, add a description of the deliverable, and optionally set an iteration limit. The resulting event has the type `user.define_outcome` and goes out with the beta call `client.beta.sessions.events.send`.

```python
STARTER_RUBRIC = """- Every claim cites a source URL
- Includes a summary table with one row per competitor
"""

outcome = {
    "type": "user.define_outcome",
    "description": "Write a competitor-pricing report as report.md",
    "rubric": {"type": "text", "content": STARTER_RUBRIC},
    "max_iterations": 5,
}
client.beta.sessions.events.send(session_id=session.id, events=[outcome])
```